**Does anything actually consume the On-Call Kit's paging log, or is it just a record?**

Two things draw on it. In Anthropic's On-Call Kit (anthropics/oncall-kit), `paging-log.md` holds an entry from Claude for every page or no-page decision, and the template assigns that record two downstream uses. First, it is the tuning data for alert-gardening, the kit's term for rule proposals made after an incident. Second, it supplies the on-call-health and intake-health numbers that appear in the handoff. Both the post-incident proposals and the handoff's health figures trace back to the same logged decisions, including the ones where Claude chose not to page.